A site reliability engineer runs a small server with little disk space. He must move long meeting videos into cloud storage and would rather not save each file locally first.

The Recording & Transcription guide in the Zoom plugin for Claude shows how to stream a recording directly from Zoom to Amazon S3. Its `archiveToS3` function requests `file.download_url` with axios, sending a Bearer token because the download URL requires authentication, and sets `responseType: 'stream'`:

```javascript
const response = await axios({
  method: 'GET',
  url: file.download_url,
  headers: { 'Authorization': `Bearer ${accessToken}` },
  responseType: 'stream'
});
```

With that setting, `response.data` is a stream. The function ends with `return await uploadToS3(response.data, key);`, where `key` is the S3 object name. The guide's `uploadToS3` helper uses the stream as the `Body` of the S3 upload.